**What the legacy cost report says about each charge**

For every charge, the legacy Claude API cost report can tell how much it was (`amount`, `currency`), what kind it was (`cost_type`, `description`, `token_type`), how the request ran (`model`, `context_window`, `service_tier`, `speed`, `inference_geo`) and which workspace it belongs to (`workspace_id`). Apart from the two money fields, each may come back `null`, depending on the grouping requested and the type of cost. The object carrying these eleven fields is a cost item, an entry of a time bucket's `results` array in the response of Get Cost Report, `GET /v1/organizations/cost_report`. Its successor for new integrations is `GET /v1/organizations/analytics/cost`.